AnythingMCP, a plugin in the Claude marketplace that makes business APIs available to Claude as tools, lists ready-made connectors for online selling and for parcel shipping. Under e-commerce and marketplaces it names Etsy, WooCommerce, Magento, Amazon Seller Central, eBay, Kaufland, Vinted and Mercado Libre. Under shipping it names DHL, DPD, GLS, Sendcloud and Shipcloud. Both groups belong to the plugin's set of 180+ one-click connectors.